**Q: I've been writing Python services for years, and I normally validate at the boundary with outside callers. With the Claude API, Claude supplies the arguments to my tools. Can I skip the checks?**

Keep them. A tool function, meaning a Python function that Claude calls when it needs additional data, should validate its inputs. Check that required parameters aren't empty or invalid, and raise an error when they are.

A check can be as small as two lines inside the function:

```python
if not date_format:
    raise ValueError("date_format cannot be empty")
```

Here an empty `date_format` argument raises an error before the function does any work. Validation is particularly important because Claude can see the error message and might call the function again with corrected parameters.